**Building a read-only directory page for our Claude Enterprise organization. Which permission does the key need, and which calls cover the roster and the detail view?**

Give the Enterprise Admin API key the `read:members` scope, which covers both reads. For the roster, `GET /v1/organizations/users` lists members with the most recently added people first. For the detail view, `GET /v1/organizations/users/{user_id}` returns one member by ID. In the Python SDK, with the key in `ANTHROPIC_API_KEY`:

```python
import anthropic

client = anthropic.Anthropic()

for user in client.organization.users.list(limit=20):
    print(f"{user.id}: {user.email} ({user.role})")

member = client.organization.users.retrieve("user_01AbCdEfGhIjKlMnOpQrSt")
print(f"role: {member.role}")
```

The SDK fetches further pages as you iterate, so `limit` sets the page size and not the total.